Despite the shared word, async tools on the Claude Messages API are unrelated to async functions in application code. The feature is about the conversation: a slow custom tool call is answered with a `tool_result` whose `status` is `"running"`, and its result is sent later. Python's `AsyncAnthropic` and `@beta_async_tool` are about async functions in the developer's own program, which is a separate matter from this feature.